An Analytics API key with the `read:analytics` scope is the credential needed for reports by claude.ai project and project tag, a beta feature of the Usage and Cost Analytics API for Claude Enterprise. The organization's primary owner turns on the Analytics API and creates this key. One restriction applies: a key belonging to a parent organization can't report by project tag.